Meeting transcripts in a team note-taking service exist only as strings in the memory of a Java process. To upload one to Claude Platform as a file, the developer writes it to disk and immediately reads it back, a detour that exists only because he assumed uploads need a path.

The Anthropic Java SDK can upload in-memory bytes. It accepts files through `com.anthropic.core.MultipartField`, whose value here is an `InputStream`, so wrapping the bytes in a `java.io.ByteArrayInputStream` is enough. He sets a filename and a content type on the field and passes it to `FileUploadParams.builder().file(...)`.

```java
FileUploadParams params = FileUploadParams.builder()
    .file(
        MultipartField.<InputStream>builder()
            .value(new ByteArrayInputStream("content".getBytes()))
            .filename("document.txt")
            .contentType("text/plain")
            .build()
    )
    .build();

FileMetadata fileMetadata = client.files().upload(params);
```

In the real service, the transcript string replaces `"content"`, and `client` is the application's `AnthropicClient`.